The `anthropic-user-profile-id` header carries a customer's user profile ID on Claude API requests. A platform that offers Enterprise Frontier Safeguards (EFS) includes this header on every request made for an onboarded customer and routes the request through the workspace suited to that customer. Real requests for the platform's first EFS customer wait until the platform has verified that its setup works.